**Refused batch requests: find, collect, resend**

Refused batch requests on the Claude API carry the result type `succeeded`, the same type that answered requests have. This explains batch results that list no errors while some entries lack an answer. To recover them, go through every `succeeded` result and read its `stop_reason`. Those with the value `refusal` are the declined requests, which can be gathered together and sent again.